**Decision guide: load it upfront or defer it on the Claude API?**

An agent on the Claude API pays for its prefix, the system prompt and tool schemas, on every request. Context can sit in that prefix or be fetched on demand. These questions settle which.

**Is it a large reference document that few calls use?** Take it out of the system prompt and write a custom lookup tool for it. An underwriting manual of roughly 11K tokens, for instance, can sit behind a `read_manual` tool that returns only the requested section. Accept that each lookup adds a tool turn.

**Do most calls consult the document anyway?** Leave it where it is and let prompt caching make the repeated tokens cheap. A cached system prompt is the cheaper option in this case. Retrieval comes out ahead only when the material is both big and seldom needed.

**How heavy are the tool schemas?** The tool search tool keeps tools marked `defer_loading: True` out of the prefix until Claude needs them.

| Schema load | What to expect from tool search |
|---|---|
| About a dozen tools | Modest savings; the Claude Cookbook's cost optimization example of August 9, 2026 saved 429 tokens |
| More than ~10K tokens of schemas | It often pays for itself |

Agents connected to MCP servers reach the ~10K-token mark fast.

**Did cost per task actually fall?** Prefix size alone cannot answer this. Deferred context has to be found, and the search can consume more tokens than an upfront read would have. Because the result depends on the trajectory your agent follows, run your own eval with and without the change before keeping it.